**Q: If I filter the TRES `platformSettings` query by just a platform, I get only the platform-wide config and none of the wallet-level stuff, right?**

That's mistaken. With `platform` alone, the TRES `platformSettings` query returns the platform-wide settings plus all per-wallet overrides for that platform. The tres-settings-management skill in the TRES Finance plugin describes four cases, where `internalAccountId` identifies a specific wallet:

- With no arguments, the query returns all stored platform settings.
- With `platform` only, it returns the platform-wide settings and every per-wallet override on that platform.
- With `platform` and `internalAccountId` together, it returns only the per-wallet override.
- With `internalAccountId` only, it returns all platforms for that wallet.